The Mergify plugin, made by Mergify for the Claude marketplace, contains skills for the Mergify CLI that span five areas of work done from the terminal. They manage merge queues and stacked pull requests. They also cover Test Insights, which includes flaky tests and quarantine. The remaining two areas are merge protections and Mergify configuration.